`AnthropicSelfHostedEnvironmentAccess` belongs on the IAM principal that a self-hosted sandbox's environment worker authenticates as on Claude Platform on AWS. It contains no wildcards, only these named actions:

- `GetEnvironment`
- `ProcessEnvironmentWork`
- `GetSession`
- `UpdateSession`
- `GetSkill`
- `CallWithBearerToken`

Among the AWS managed policies that are sufficient to run such a worker, this six-action policy is the narrowest.